**Pairing session: a Go developer ports a worker off Vertex AI**

*Senior:* We're targeting Claude Models on Google Cloud (Anthropic managed), where Anthropic operates the Claude API behind our Google Cloud project. What's done?

*Junior:* First-time setup is finished. I was about to generate an API key.

*Senior:* There aren't any on this platform. The Claude Console can't issue one for this organization, and the client ignores `ANTHROPIC_API_KEY`, `ANTHROPIC_AUTH_TOKEN` and `ANTHROPIC_BASE_URL`. Get `roles/claude.user` on the project, then run `gcloud auth application-default login`. The client takes a Google access token from Application Default Credentials.

*Junior:* Next I drop the `vertex` package for the beta `googlecloud` one.

```go
import "github.com/anthropics/anthropic-sdk-go/v2/googlecloud"

client, err := googlecloud.NewClient(ctx, googlecloud.ClientConfig{})
```

*Senior:* Right. Set `ANTHROPIC_GOOGLE_CLOUD_PROJECT` and `ANTHROPIC_GOOGLE_CLOUD_WORKSPACE_ID`. Any older model ID shaped like `<name>@<date>` becomes `<name>-<date>`. Did anyone review data location? Vertex AI's regional and multi-region endpoints have no counterpart, so that check belongs before the port.

*Junior:* It was reviewed last week. Should I keep the guards that skip features Vertex AI lacks?

*Senior:* Vertex AI's limits don't govern this platform. Assume Claude API behavior, apart from documented platform or feature-availability differences. The same goes for our Python and TypeScript code, where `AnthropicVertex` must not be used for it.

*Junior:* One model request now returns a 404 `not_found_error`.

*Senior:* That means our organization doesn't have access to that model. Pick a different one.